**Does RailCore answer in Claude with plain text only, or is there anything visual?**

RailCore, the Indian Railways connector in the Claude marketplace, shows cards in the conversation. The cards cover six things: the live train on its route, the station board, the trains between stations, a seat calendar, the coach order, and your trip. When reading the live train card, keep in mind that RailCore's live positions can lag by a few minutes and that every answer says when it was last updated.